A trainer who coaches new phone agents asks a colleague to build a page that shows past calls, and the colleague wonders whether every way of listing them needs an admin permission. The Zoom plugin for Claude answers this in its granular OAuth scopes reference, which maps Zoom Contact Center endpoints to scopes, the permission strings an app requests.

According to that reference, the four recording list endpoints split into two pairs. List recordings and List engagement recordings show only `contact_center:read:list_recordings:admin`. List a user's recordings and List queue recordings show two scopes:

```
contact_center:read:list_recordings:admin
contact_center:read:list_recordings
```

The second string has no `:admin` suffix. A page built on per-user or per-queue listing therefore has a non-admin scope listed for it, while List recordings and List engagement recordings have only the admin one.